To show a user what the agent said in a self-hosted Claude Managed Agents session, Python code filters the event stream twice. It first picks out the events that hold the reply, then picks the text blocks inside each event's `content`. The second test is `block.type == "text"`, and the first matches the type `agent.message`:

```python
def print_reply(event):
    if event.type == "agent.message":
        for block in event.content:
            if block.type == "text":
                print(block.text, end="")
```